**Q: Querying Domino data from Python code: which SDK, which clients, and does Claude's Domino Data Lab plugin cover them?**

The SDK is the domino-data Python SDK, also named `dominodatalab-data`, which is used for programmatic data access in Domino. The Domino Data Lab plugin in the Claude marketplace covers it through a component called domino-data-sdk. Two clients split the work: `DataSourceClient` is for SQL queries and object storage, while `DatasetClient` is for dataset files. TrainingSets are covered by domino-data-sdk as well. For a SQL query or an object store, the relevant client is `DataSourceClient`, and for files in a dataset it is `DatasetClient`.